**I assumed Claude Code ran mods in the order I installed them. How is the order really decided?**

When several mods hook one event, Claude Code sorts the chain by where each mod comes from, in four groups:

1. The built-in guard `sec-default@builtin` (when it loads), mods your organization lists in the `prependPlugins` setting, and then any other mod that counts as the organization's and isn't in `appendPlugins`.
2. The mods you install.
3. Mods your organization lists in the `appendPlugins` setting.
4. Other mods built into Claude Code.

Earlier groups see an event first, so a mod you install sits behind the organization's prepended mods and ahead of its appended ones.